**Q: The base app runs. How do I change what the analyst agent does in the assistant-ui × Claude Managed Agents quickstart, and when does the change take effect?**

Edit `agents/spreadsheet-analyst.md`, then run a bare apply:

```
ant apply --yes
```

This publishes your edit as a new version of the agent, and the next session picks it up.

The CLAUDE.md for this quickstart (`managed-agents/assistant-ui` in anthropics/claude-quickstarts) treats such changes as extensions that Claude should offer only after the base app works, asking which ones, if any, you want. For the exact shapes of the fields involved, it directs Claude to the `shared/managed-agents-*.md` docs in the `/claude-api` skill.